**Q: How can I find channels across a Zoom account, and is there an API call for a channel's retention settings?**

The account-level endpoints of the Zoom Team Chat API cover both needs, as listed in the Team Chat reference of the partner-built Zoom plugin for Claude (anthropics/knowledge-work-plugins).

For finding channels, `GET /chat/channels` lists the account's public channels (`getAccountChannels`), and `POST /chat/channels/search` searches a user's or account's channels (`searchChannels`). The search endpoint uses POST.

A channel's retention policy has its own path:

```
GET   /chat/channels/{channelId}/retention
PATCH /chat/channels/{channelId}/retention
```

GET reads the policy (`getChannelRetention`) and PATCH updates it (`updateChannelRetention`). All four operations belong to the Chat Channels (Account-level) tag.